**Hosts that allow one session per SSH connection and Claude Desktop**

Claude Desktop's built-in SSH client needs the host's SSH server to accept several sessions over a single connection. A server whose `sshd_config` contains `MaxSessions 1` doesn't allow that, which leaves two remedies for SSH remote sessions. The administrator can set a higher limit, such as 10, the OpenSSH default. Alternatively, devices can connect with the OpenSSH client in place of the built-in one. While preparing the server, also turn on its SFTP subsystem.